Two teammates at a logistics company disagree about the instructions for a helper in their Claude Code plugin. Amara's draft runs to 12,000 characters, while Felix thinks a single sentence would be enough.

The agent-development skill in the plugin-dev toolkit settles the numbers. An agent's system prompt, the Markdown body of the agent file that defines its behavior, must be 20-10,000 characters long. The skill names 500-3,000 characters as best. It also says the structure should have clear responsibilities, process and output format.

Amara's draft exceeds the 10,000-character maximum and has to be cut. Felix's sentence could clear the 20-character minimum, but it would sit well below the recommended range and would lack the expected structure. They agree on a version between 500 and 3,000 characters that lists what the agent is responsible for, the steps it follows and the format of its results.